# Four LLM-Judge Biases Compared

An LLM judge is a language model used to grade another model's output. The audit checklist in the eval-audit-and-sweep skill, from Anthropic's "Picking the Right Model" workshop in the cwc-workshops repository, calls such judges convenient and often the only practical option for open-ended tasks, and it names four biases to check for when a grader calls a model.

| Bias | Tendency the checklist describes | What the checklist looks for |
|---|---|---|
| Position bias | In a side-by-side comparison, judges systematically favour one position regardless of content. | A/B order is randomised per example, or each pair is scored twice with positions swapped and the results averaged. |
| Verbosity bias | Left uncontrolled, judges reliably prefer the longer answer even when the extra length adds nothing. | The rubric tells the judge not to reward length for its own sake, or outputs are length-normalised. |
| Self-preference | Judges tend to prefer outputs that resemble what they would have written. | The judge comes from a different provider, or a jury of judges from different families decides by majority vote. |
| Label deference | Judges defer to whatever is framed as authoritative, regardless of quality. | The judge is never told which response is the "reference," "baseline," or "human" answer. |

The four differ in where the remedy is applied. Position bias is handled in how each pair is ordered and scored. Label deference is handled by withholding information from the judge. Verbosity bias can be addressed either in the rubric's wording or by normalising the outputs for length. Self-preference depends on which model does the judging, so the check is whether the judge belongs to the same model family as any model under test. The checklist says a cross-provider judge or a mixed jury mitigates this bias.